**Q: Which nf-core pipelines does the bio-research plugin fully support for public GEO/SRA data, and how does it decide which one fits my study?**

A: The nextflow-development skill in Anthropic's bio-research plugin auto-detects the pipeline from the study's library strategy, meaning the type of sequencing assay, such as RNA-Seq or ATAC-seq. Three pipelines have full support:

| Library strategy | Pipeline |
|---|---|
| RNA-Seq | nf-core/rnaseq |
| ATAC-seq | nf-core/atacseq |
| WGS/WXS | nf-core/sarek |

WGS and WXS stand for whole-genome and whole-exome sequencing. Full support means that the skill provides configs, samplesheet generation and documentation for the pipeline. For other library strategies, such as ChIP-seq, the skill suggests a pipeline but requires manual setup following the nf-core documentation.